**Customize (sidebar item before Claude Desktop 18.57950.0)**

**Customize** is the sidebar item that leads to plugins on Claude Desktop versions earlier than 18.57950.0. On those releases, a Claude for Government user finds their plugins on the **Plugins** tab inside **Customize**. From version 18.57950.0 on, the sidebar item itself is called **Plugins**. A plugin is a package that adds capabilities such as skills, slash commands, sub-agents, and hooks to Claude in a single step.